A cost accountant at a valve manufacturer asks Claude what the grinding step cost on a finished job. He receives the raw times with a note that their unit is unconfirmed, and no cost figure. He wants to know why the calculation stopped short.

His plant runs Infor M3, an ERP system that sets the time unit for operation times per work center. Since the unit is set at that level, the Claude for Manufacturing plugin asks for it during onboarding and never assumes it. The answer is kept under `### ERP scope` in the plant's profile. According to the plugin's ERP connector file, until the unit is recorded, operation times are reported just as they were read, marked with the unit unconfirmed, and left uncosted. Costing fields like `RunTime` and `UsedLaborRunTime` depends on the accountant's plant supplying that unit first.